**My RAG app uses embeddings for retrieval. Isn't that enough? I assumed vector search always finds the best passages.**

Not always. Embedding-based retrieval, usually called semantic search, ranks passages by conceptual similarity. It is good at context and meaning, but it does not check whether a passage contains the exact term that the user typed, so it can miss exact matches and return results that are only related in topic. Anthropic's Claude Academy course "Building with the Claude API" points this out as a common discovery when building a RAG pipeline. Its remedy is to pair semantic search with lexical search, meaning classic text matching, using an algorithm called BM25.